**I'm new to product management and keep seeing the Productboard connector in the Claude marketplace. What is it pitched for?**

Its listing names three uses: analyzing customer feedback, developing your product roadmap, and automating product ops, all with Claude. Those line up with what Productboard holds, since it is a product management platform where teams capture feedback, plan features and initiatives, and write specs. For the product ops part, the listing gives two examples of recurring work that Claude takes on when the connector is paired with a scheduled agent: creating status updates and flagging stale features. Before trying any of it, a Productboard workspace admin needs to turn on MCP access.